**Q: What safety nets belong in an Agent Skill whose mistakes would be expensive? I'm new to this and don't know the usual approach.**

Build in two kinds. Critical operations get validation or verification steps, and quality-critical tasks get feedback loops.

One way to validate is the "plan-validate-execute" pattern: Claude first writes a plan in a structured format, a script checks that plan, and only then is it carried out. For updating 50 PDF form fields from a spreadsheet, the plan could be a `changes.json` file, and the workflow runs analyze → create plan file → validate plan → execute → verify. Claude can iterate on the plan without touching the originals, and specific error messages from the script help it fix issues. The pattern suits batch operations, destructive changes, complex validation rules and high-stakes operations.